**Q: Where's the point of diminishing returns on the effort scale for Claude Fable 5.2?**

It comes at `high`. Claude Fable 5.2 gives you most of its capability gain at that level. Past it, at `xhigh` and `max`, improvements are uneven and depend on the task.

The step just below matters more consistently. Going from `medium` to `high` lifted scores on most of the coding and knowledge-work evaluations that Anthropic tracks. It also costs extra tokens and extra time. So if your own evals score as well at `medium` for a given workload, move that workload down to `medium`, and keep `high` for the ones where results drop.